**Planning around how long a Claude model stays available**

A freight company's dispatch software summarizes driver reports with Claude Fable 5 and uses other Claude models elsewhere. The team lead is drafting next year's roadmap and needs to know how long each one will keep running. His current method is to skim announcements and guess.

The Claude Platform "Model deprecations" page answers this in one place. It gives the lifecycle status and the retirement commitments for every Claude model, at `https://platform.claude.com/docs/en/about-claude/model-deprecations`. He can look up each model the software calls and copy both items into the roadmap.

For Claude Fable 5 (`claude-fable-5`), the status is Active (legacy). It was released June 9, 2026, and its retirement is not sooner than June 9, 2027. The model is still available, and Anthropic suggests considering a migration to Claude Fable 5.2, the current Fable model.